Product descriptions for an artisan marketplace stream onto the seller's screen as Claude writes them. Hoping to make the words appear more quickly, the developer turned down how hard the model works. Each description now finishes earlier, yet the text scrolls by at the same pace. This is how the effort setting on the Claude API behaves. Effort controls how many tokens the model spends, so a lower level produces fewer tokens and each call ends sooner, while output speed (the rate at which tokens are written) stays about where it was. The time saved comes from writing less. The price is some capability, so the developer should score the descriptions on an eval, a set of test listings with quality checks, before shipping the lower level, and should report the gain as time to finish.